**`disableDesktopLocalSessions` and `disableSshSavedPasswords` across two sources**

`disableDesktopLocalSessions` turns off local sessions in Claude Desktop, and `disableSshSavedPasswords` turns off saved SSH passwords. In v3.1623.0 or later, `true` on the computer, or in server-managed settings once Desktop has fetched them, takes effect even when the other source says `false`. To loosen either key, remove `true` wherever it was set. Set `true` in server-managed settings and on each computer so that the key still applies while Desktop has only one source.

```json
{
  "disableDesktopLocalSessions": true,
  "disableSshSavedPasswords": true
}
```